**Hook callback in the Claude Agent SDK: how do I tell which agent triggered it?**

Read `agent_id` and `agent_type` from the hook input. A programmatic hook is a callback passed to `query()`, and its first argument is the hook input, which carries those two fields to identify the agent that fired the hook. They matter because programmatic hooks also fire inside subagents, so one callback can be invoked by different agents. In Python, the first argument is a dict:

```python
async def log_agent(input_data, tool_use_id, context):
    print(input_data.get("agent_id"), input_data.get("agent_type"))
    return {}
```

Returning an empty dict from a `PreToolUse` callback makes no decision, so normal permissions apply. In TypeScript, the first argument has the type `HookInput`.